A data journalist named Marta connects Claude to Wolfram Alpha for quick lookups, asks a one-line question, and finds a wall of text in her terminal. She suspects that her request is malformed. A long reply also appears in the Claude Cookbook recipe "Using the Wolfram Alpha LLM API as a tool with Claude", published April 3, 2024, which uses the Python SDK and `claude-haiku-5-5`.

In that example, the question was "What are the 5 largest countries in the world by population?" The Wolfram Alpha LLM API supplied the ranking and much more: names, flags, locations, geographic properties, demographics, capital cities, economic properties, employment data, the UN Human Development Index and Wikipedia page hits history. Marta can find the direct answer under the "Result:" label. The recipe's code passes the entire text back to Claude with `str(tool_result)` and does no trimming.